**Seeing review costs by week or by repository**

To watch how much Claude's automated GitHub pull request reviews cost over time, look at spend week by week in the weekly cost chart of the analytics dashboard. To compare repositories, check the average cost listed for each repo in a column in admin settings. Both views track the spend of Code Review for Claude Code, a feature available to organizations on Team and Enterprise plans.